**I do insurance reserve reviews and I'm confused about which Claude tool to open first. Do I do the whole thing in Excel?**

No, the work is divided among three tools. In Claude Academy's reserve review use case, you start in a conversation with Claude, using Claude Cowork. There Claude reads the reserve workbook, validates the formulas and compares the numbers with the prior period. Next you open the workbook in Excel and make the fixes with Claude for Excel, the add-in that works in a sidebar next to the open file. Last comes the filing narrative, which you draft in Claude for Word with the filing memo open. The order is therefore Cowork for validation and comparison, Claude for Excel for corrections, and Claude for Word for the memo.